**If the agent refuses something and I follow up with a rephrased request, do the scripts that were running get wiped?**

They stay open. On the primary thread of a Claude Managed Agents session with async tools (beta), the message you send after a refusal doesn't end the scripts, and the agent can read it before they finish.

Those scripts are limited for a while, though. After the refusal, each new call fails, and no event records the failure. Calls keep failing until the agent produces a response that isn't a refusal, so sending your message doesn't by itself let new calls run.